**How do I tell what the user uploaded from what Claude produced with tools?**

*I want two folders per chat in my Compliance API export: inputs and outputs. Which field marks Claude's outputs?*

Look at `generated_files`. On each message returned by Get chat messages, the Compliance API endpoint for Claude Enterprise chats, that array holds files the assistant created during the conversation through tool use. PDFs, spreadsheets and slide decks are typical examples, and the array usually shows up on assistant messages. It can be `null`.

User uploads sit in a separate array, `files`. One caveat for your folder split: on an assistant message, `files` can also include files Claude gave the user from a session in the cloud, so `generated_files` is not the only place Claude's files appear. Versioned documents such as code or Markdown are listed under `artifacts`.